Suppose a customer names a deployment role `anthropic-efs-deployer` and it is refused by the customer-held Amazon S3 bucket created from Anthropic's Enterprise Frontier Safeguards (EFS) CloudFormation template. The bucket policy refuses every S3 action to roles named `anthropic-efs-*`, sparing only roles in the same AWS account, with no path, named `anthropic-efs-${RoleDigest}-*`, where RoleDigest is the stack's 20-character value. A customer's own role that needs the bucket should keep `anthropic-efs-` out of its name and path. Roles from other accounts or stacks are stopped by `OnlyThisStacksAnthropicRoles`, and roles matching `role/*/anthropic-efs-*` by `NoAnthropicRoleUnderAPath`.